The Campaign Monitor plugin's listing in the Claude marketplace ends with a warning: "Only use plugins from developers you trust." The listing goes on to say that Anthropic does not control which tools developers make available. It adds that Anthropic cannot verify that those tools will work as intended or that they won't change.